A solo practitioner racing a busy afternoon wants to skip the warnings and simply have the client's dispute letter saved to the matter folder. Counter mode of the takedown skill, part of the ip-legal plugin in Anthropic's claude-for-legal repository, does not allow that shortcut. Its instruction to Claude is direct: "Do not write the final output without explicit engagement."

The engagement is with the gate, the warning box shown before a DMCA counter-notice is delivered. It covers perjury and the consent to federal court jurisdiction, and it lists four confirmations, including attorney review. Only after the user engages explicitly does the skill write the final file:

```
<matter-folder>/takedown/<slug>/counter-notice-v<N>.md
```

The skill lists bypassing the gate among the things it does not do, and the gate runs every time in `--send` and `--counter` modes.